**`challenge_failed` in the MCP Events extension**

`challenge_failed` is a value of `data.reason` on a `CallbackEndpointError`, as defined by the Model Context Protocol (MCP) Events extension (SEP-3415, created 2026-10-05, status Final). Before delivering webhook events to an unverified callback URL, a server can POST a `verification` envelope holding a single-use `challenge` nonce. `challenge_failed` means that the endpoint was reachable but did not echo that nonce back. An endpoint that could not be reached at all produces the same `CallbackEndpointError` with a connection-failure category instead: `connection_refused`, `timeout` or `tls_error`.